The National Institutes of Health (NIH) Public Access Policy, as described in the example text of the template in Anthropic's clinical-trial-protocol skill, ensures that the public has access to the published results of NIH-funded research. It requires scientists to submit final peer-reviewed journal manuscripts that arise from NIH funds to the digital archive PubMed Central upon acceptance for publication.